**Where to turn on Skills and create a project**

To try procedural expertise and background knowledge together on an analysis task, a Claude.ai user needs both Skills and a Project. As of March 5, 2026, Anthropic's directions were to switch Skills on under Settings → Features and to set up an initial project at claude.ai/projects, then pair that project's knowledge with Skills for an upcoming analysis. These directions form the Claude.ai part of the getting-started advice in the guide "Skills explained."